`tres-report-analyzer`, a skill in the TRES Finance plugin for Claude Code, gives Claude a fixed order for presenting what it finds in a TRES Finance report export. Findings are arranged by importance in four groups:

1. Red flags (if any)
2. Key metrics
3. Notable items
4. Action items (if any)

The first and last groups are conditional and appear only when the report gives rise to them. Key metrics and notable items carry no such condition.